A primary school teacher asked Claude in Cowork to build a small quiz as a web page. When she viewed it inside the app, the Print button did nothing, and the pop-up meant to say "Correct!" never appeared.

She was using Cowork's file preview for HTML and SVG files, which Claude Desktop v4.16336.0 (2026-11-03) changed. Alert, confirm and print dialogs were removed from these previews, even when a button clicked in the page triggers them. A previewed page can also start a download only shortly after a click inside it.

For a quiz that gives feedback in the preview, she can ask Claude to write the result into the page itself instead of using an alert. The same release fixed hung previews: one no longer stays on screen under the next file's name or keeps running after it closes.